The output of the Docker Compose test-load command for a self-hosted Claude Managed Agents backup tells you whether the backup passed. That command recreates the second database, `${POSTGRES_DB}_restored`, and loads the backup into it. On success it prints these lines and no error follows them:

```text
DROP DATABASE
CREATE DATABASE
```

When an error does appear, fix its cause and run the same command again.